**`onRenderedAppOpened` (Zoom Apps SDK)**

`onRenderedAppOpened` is a Zoom Apps SDK event that fires when the Layers API rendering context is ready. The Zoom plugin's Layers API reference (anthropics/knowledge-work-plugins) calls it the best signal that CEF, the Chromium Embedded Framework used by camera mode, has been initialized. After the event arrives, an app can safely call `drawParticipant`, `drawImage` and `drawWebView`.

```javascript
zoomSdk.addEventListener('onRenderedAppOpened', () => {
  // Safe to call drawParticipant, drawImage, drawWebView
});
```